**The context window cost of Agent SDK features**

The context window of a Claude Agent SDK agent grows fuller with every extension feature you enable. CLAUDE.md, skills, subagents, hooks, and MCP all extend an agent's behavior, and each one that is turned on adds to that context. How content arrives varies: CLAUDE.md loads every session, whereas skills provide descriptions at startup and load their full content when relevant.